**Evaluation brief: interpreting Anthropic's advisor prompt numbers before running your own**

Teams tuning the advisor tool, a beta feature in which an executor model consults a stronger advisor model during generation, often start from three results Anthropic reported for its optional system prompt blocks.

| Block | Test | Result |
| --- | --- | --- |
| Haiku coding block (Claude Haiku 4.5 executor) | Internal coding benchmark | Pass rate up roughly 7.5 percentage points over the built-in default |
| Haiku coding block | Internal browse-comprehension benchmark, n = 1,266 | Accuracy down roughly 4 percentage points against the built-in default |
| Opus checkpoint block (Opus executors, no single version specified) | Under-calling tasks | Pass rate up roughly 7 to 10 percentage points; roughly flat net on a mixed workload |

Three points shape how far these figures carry.

First, all three come from close variants of the published text. For the two gains, the stated difference is in the Hard rule, which requires a consult before the first state-changing action. Its carve-out exempting read-only commands (`ls`, `cat`, `grep`, `find`) was added to both blocks after measurement.

Second, the Haiku results point in opposite directions by task type. An early consult reliably earns its cost on coding, while retrieval accuracy falls. A workload combining coding with substantial lookup should stay on the standard suggested timing and advice blocks, or gate the swap on a workload-type signal the application already computes.

Third, the flat Opus result is a gain offset by a loss, since the checkpoint caused Opus to over-call on tasks whose first action needs no planning. Scoring under-calling tasks separately from no-planning tasks keeps both effects visible.